**Claude in Chrome and your logged-in session**

Claude in Chrome, used from Cowork, works within your authenticated browser session, meaning the session in which you are already signed in. Because of this, you should log into the target site before you start the Cowork task. For vendor onboarding, that means signing into the procurement portal first and then letting Claude fill the intake forms.